**I'm new to Zoom development and a bit lost. I need an SDK key and secret for Cobrowse, and a coworker told me both are in the Zoom Marketplace. Is that right, and where exactly do I look?**

Your coworker is right. According to the Cobrowse SDK environment variables reference in the Zoom plugin for Claude (in the `anthropics/knowledge-work-plugins` repository), both values are in the same place: open the Zoom Marketplace, go to your Cobrowse/Contact Center SDK app, and look under App Credentials.

The key goes into `ZOOM_SDK_KEY`, which is used for SDK identity. The secret goes into `ZOOM_SDK_SECRET`, which is used for SDK auth signing. Both are required `.env` keys, and the reference says that the secret should stay server-side.